A project-scoped install of the corporate-legal plugin (Anthropic's claude-for-legal repository) limits reading to files in the current directory, leaving out places like Downloads, Documents or Dropbox. When setup starts inside a project folder, Claude's instructions are therefore to give a single warning that the plugin may be scoped this way and ask for confirmation before proceeding. The user can either keep project scope and move files in, or pause and reinstall user-scoped per QUICKSTART.md. Nothing is said when the working directory is the home directory. The cold-start-interview skill names this its install scope check.